Two rounds of prompt edits capture the wins when a developer uses an eval to make a Claude-powered app cheaper. That pattern reflects measurements on representative benchmark evals and should be re-measured on the app's own eval, but it shapes planning: prompt work gets a small allowance, not an open-ended one. A search that edits prompts for two different models tracks each model's rounds on its own count. The resulting rule is a cap of roughly 3-4 prompt rounds per model.